The advisor tool on the Claude Platform is a server-side tool that, according to Anthropic's April 9, 2026 announcement, Sonnet and Haiku know to invoke when they need guidance; the announcement's evaluations used Sonnet 4.6 and Haiku 4.5. The executor, meaning the model running the task, decides when to invoke it. Anthropic then routes the curated context to the advisor model and returns the plan, and the executor continues. The whole handoff happens inside a single `/v1/messages` request, with no extra round-trips or context management.